The Hello World Zoom App in the partner-built Zoom plugin has two fallbacks for running outside Zoom. Errors during SDK initialization are caught, and the page shows "Not running inside Zoom client" with a link to `/install`, the route that begins installation. A timer adds a second check: if the content still reads "Loading..." after 3 seconds, it is replaced with "SDK timed out" and an install link.

```javascript
setTimeout(() => {
  if (document.getElementById('content').textContent === 'Loading...') {
    document.getElementById('content').innerHTML =
      '<div class="error">SDK timed out. <a href="/install">Install App</a></div>';
  }
}, 3000);
```